Before spending on eval runs, the developer of a crossword-clue generator asks what has to be settled so that a search for a cheaper Claude API configuration gives a trustworthy answer. The plan is to walk a grid of cells, each one model tier at one effort level.

That walk cannot run without four rules. First, the quality floor, the score a cell must reach, is registered before round 1. Second, a cell whose margin over the floor is inside the noise bar, the run-to-run variation measured from baseline repeats, needs n >= 2 runs before it is promoted to incumbent, the cell whose cost later probes must beat. Third, fails inside the noise bar are re-tested before the walk raises effort because of them. Fourth, pruning a cell on projected cost is calibrated deferral rather than deletion, so the cell can return if the projections recalibrate.